`IZoomVideoSDKIncomingLiveStreamHelper` is the class for an incoming live stream in the Zoom Video SDK for Linux. It heads the Streaming group in the Linux API reference of the Zoom plugin for Claude, where the other four classes deal with broadcast. `IZoomVideoSDKBroadcastStreamingController` is the broadcast controller and `IZoomVideoSDKBroadcastStreamingViewer` is the broadcast viewer. `IZoomVideoSDKBroadcastStreamingAudioCallback` and `IZoomVideoSDKBroadcastStreamingVideoCallback` are the broadcast callbacks for audio and for video.